**`defer_loading` on a tool definition**

`defer_loading` is a field on a Claude API tool definition, placed alongside `name`, `description` and `input_schema`. Set to `true`, it marks the tool for on-demand loading: the definition enters Claude's context only after Claude discovers it through tool search, the feature that lets Claude 4.5 and later models search a tool catalog. A tool that lacks the field loads into context immediately. In JSON:

```json
{
  "name": "get_weather",
  "description": "Get current weather for a location",
  "input_schema": {
    "type": "object",
    "properties": {
      "location": { "type": "string" },
      "unit": { "type": "string", "enum": ["celsius", "fahrenheit"] }
    },
    "required": ["location"]
  },
  "defer_loading": true
}
```